`between_tools` is the thinking type that turns thinking off on Claude Sonnet 5.5. Claude Sonnet 5.6 rejects it. A Messages API request to `claude-sonnet-5-6` that includes `thinking={"type": "between_tools"}` (Python SDK syntax) returns a 400 `invalid_request_error` with this message:

```text
"thinking.type.between_tools" is not supported for this model. Use "thinking.type.adaptive" and to minimize thinking, set "output_config.effort" to "low".
```

The message names the replacement: adaptive thinking, where the model determines when and how much to think, combined with `low` effort to keep thinking minimal.